A new site reliability engineer at an online bookshop is reviewing how the company set up @Claude, the agent that responds when tagged in a connected chat surface. She finds two identity profiles where she expected one, and she asks whether merging them would be simpler. One team also runs an experimental channel for trying out new settings.

The `config-guide` skill in Anthropic's claude-tag-troubleshoot plugin gives the reason for keeping them apart: the split limits blast radius. Under its recommended setup, a read-only profile is bound at org scope so every session can read, while the profile with write permissions is bound only to the agent scopes (channels) where Claude should be allowed to push or merge. As a result, "a misconfigured or experimental channel can't accidentally write to production repos." The bookshop's experimental channel stays off the list of channels that hold the write profile.